A property management firm's tool prints a bare list of verbs for each Claude role, and a line reading just "use" tells the reader nothing. Use what?

In the Claude Enterprise Admin API, `GET /v1/organizations/rbac_roles/{rbac_role_id}/permissions` (scope `read:members`) returns rows of type `rbac_role_permission`. Each row pairs an `action`, the thing granted, with a `resource`, the thing it applies to: the organization's product features, a connector tool, a connector OAuth scope, one connector, or every connector.

```json
{
  "type": "rbac_role_permission",
  "resource": {
    "type": "connector_tool",
    "connector_id": "mcpsrv_01WxYzAbCdEfGhIjKlMnOp",
    "tool_name": "search_tickets"
  },
  "action": "use"
}
```

Read together, this row grants use of the `search_tickets` tool on that connector. The fields inside `resource` depend on its `type`: `connector_tool` carries `connector_id` and `tool_name`, while `organization` carries `organization_id`. The tool should print both halves of every row.